**Questions and answers: condensed replies in Claude for Manufacturing**

The Claude for Manufacturing plugin condenses two kinds of output in chat: whole reports whose full page was written, and records, which are handoffs to another skill or a store. These answers follow its shared reply rules.

*What opens a report summary?* Safety does, at one line per item. An item can be a safety-flagged record, a record listed under *"Blocked — safety status unknown"*, or the statement *"Safety status: not assessed"*. Lockout lines precede everything, appear in full and are left out of the 200-word limit.

*What follows?* Next come the site, production day and data freshness (complete, or the gap); then good output against plan with OEE (overall equipment effectiveness) or the reason it is not computed; then up to three exceptions; then today's decisions or *"No decisions waiting today."*; and last the page's URL or file path. Each item is one sentence.

*Does asking for part of the report produce a shorter summary?* No. Picking or skipping sections, asking a question, asking to see a record or wanting text to paste all get a full answer in the reply, in report order, though the page may also be saved. Quotes, NCRs, 8Ds, RFQ packages and email drafts, which someone signs or sends, are never summarised.

*How is a record condensed?* It is saved in full where its contract directs, or next to the run's other outputs, and the reply names the file. A table of about a dozen rows at most shows the key, the status and whichever decision fields exist, under their contract names: `fields_missing`, `data_complete`, `decided_by`, `decided_at`, `follows_recommendation`, `actuals_confidence`, `geometry_path`, `reading_basis`, `approval`. Several records get a row each; a lone record gets a row per field.